**The `reg-change-monitor` agent**

`reg-change-monitor` is an agent in the regulatory-legal plugin of Anthropic's claude-for-legal repository. It watches the regulatory feeds, and when a change matches something in the user's policy library (the indexed set of internal policies), it flags that change for a gap-check. The plugin's cold-start-interview skill mentions the agent in its closing note about how the practice profile improves with use.